A ski resort's snowmaking planner last ran in April. In November its first request fails, and the retry loop resends the identical request with the same result. The request still names the container that Claude's code execution tool used in spring. Containers expire 30 days after creation, and the API answers a request that references an expired one with an error; it does not restore it. Retrying cannot help while the old ID is attached. Sending the request with the `container` parameter left out gets a new container, as in this Python SDK call:

```python
response = client.messages.create(
    model="claude-opus-5-6",
    max_tokens=4096,
    messages=[{"role": "user", "content": "Start a new snowmaking schedule file"}],
    tools=[{"type": "code_execution_20250825", "name": "code_execution"}],
)
new_id = response.container.id
```

The planner stores `new_id` in place of the expired ID.